`thread` is a parameter added to a normal Claude Messages API request, and it works together with the beta header `message-threads-2026-08-12` to enable message threads, which are short-lived server-side conversations. Before calling the model, the API reassembles the conversation on its side. What comes back is the usual message. In the Python SDK the header goes in `betas`:

```python
client = anthropic.Anthropic()

first = client.beta.messages.create(
    model="claude-opus-5-6",
    max_tokens=1024,
    messages=[{"role": "user", "content": "Can you help me plan a garden?"}],
    thread={"type": "create"},
    betas=["message-threads-2026-08-12"],
)
```